The server-side fallback beta headers also count toward the header requirement of fallback credit, the Messages API beta that reduces what a retry on another model costs after a refusal. Their values are `server-side-fallback-2026-07-01` and `server-side-fallback-2026-06-01`. They are listed for a subset of platforms only: the Claude API, Claude Platform on AWS, Claude Models on Google Cloud (Anthropic managed) and Microsoft Foundry. They aren't listed for either Amazon Bedrock offering or for Claude Models on Google Cloud (Google managed).